**A new Google Cloud project gets refused**

Say a freshly created project sends its first request to Claude Models on Google Cloud (Anthropic managed) and is turned away. Google Cloud inspects every request ahead of passing it on to Anthropic, so its configuration is worth examining. With status 401, the Google Cloud credentials may be at fault. With status 403, confirm that the IAM role of the caller permits the request and that the project has `claude.googleapis.com` enabled.